**A colleague's EKS service creates its Claude client with empty parentheses and it still authenticates. How is that possible?**

The Anthropic SDK reads Workload Identity Federation settings from the environment automatically. Your colleague's Pod spec most likely sets these five variables:

- `ANTHROPIC_IDENTITY_TOKEN_FILE`
- `ANTHROPIC_FEDERATION_RULE_ID`
- `ANTHROPIC_ORGANIZATION_ID`
- `ANTHROPIC_SERVICE_ACCOUNT_ID`
- `ANTHROPIC_WORKSPACE_ID`

The first one holds the path of the projected service-account token, for example `/var/run/secrets/anthropic.com/token`. The others carry the IDs of the federation rule, organization, Anthropic service account and workspace. Once they are set, the client can be constructed with no arguments. In Python, that is:

```python
import anthropic

client = anthropic.Anthropic()
```